The executive summary seen after round two of a hillclimb eval on Claude Platform is not expected to match the one seen after round three, because it gets rewritten after every round. It is model-authored, formatted in markdown, and finalized as a 4-part summary. In `state.json`, the file the adapter passes to the report renderer, this text is the optional string `summary.narrative`.